A genealogy app keeps a family's transcribed letters at the top of each prompt and rereads about 40 million stored tokens a month. Its developer sees $10 input and $50 output for both Claude Fable 5 and Claude Fable 5.1 and calls the choice cost-neutral.

Four of the five rates do match. Claude Fable 5.1, Claude Mythos 5.1, Claude Fable 5 and Claude Mythos 5 each cost, per million tokens (MTok), $10 for base input, $12.50 for 5-minute cache writes, $20 for 1-hour cache writes and $50 for output. The Mythos models have limited availability.

The fifth rate, cache hits and refreshes, covers reading a prefix from the prompt cache. It is $0.25 / MTok on Claude Fable 5.1 and Claude Mythos 5.1, against $1 / MTok on Claude Fable 5 and Claude Mythos 5. The app's monthly rereads cost $10 on Claude Fable 5.1 and $40 on Claude Fable 5.